# Worked example: a briefing skill in Claude Desktop for Claude for Government

Dana prepares a weekly briefing and explains the same steps to Claude each time. A skill fits this need, because it is a set of instructions, optionally with scripts and resources, that Claude loads when a task matches it. Dana's administrators let members create skills.

She already has the steps written down. She gives them to Claude in Chat, asks for a file named `SKILL.md`, and selects **Save plugin** on the file that appears in the conversation. Her computer runs Windows, where saving a skill this way needs Claude Desktop 4.16336.0 or later. On a version earlier than 19.39161.0, the button would read **Save skill**.

The skill also needs two reference documents: a Word glossary and a PowerPoint template. In Chat, Claude can open Word, Excel, and PowerPoint files in a skill only with the **Advanced file analysis in Chat** feature, while it reads `.md` and `.txt` files without it. The glossary is a list of terms whose layout doesn't matter, so Dana saves it as `glossary.md`. The template depends on its layout and stays a PowerPoint file.

On her first try, Claude says that it can't open the template. Part of **Advanced file analysis in Chat** downloads in the background, so Dana waits a few minutes and tries again. If Claude still couldn't open it, her next step would be to ask her administrator.